# How to set Claude Code plugin options from the shell

A plugin's manifest can declare `userConfig` options, which are settings you supply values for. `claude plugin configure <plugin>` displays those options for an installed plugin, tells you which are set, and saves values that arrive on stdin. You need Claude Code v2.1.285 or later.

**1. See which options exist.** Use the plugin's full id, as `claude plugin list` displays it:

```bash
claude plugin configure formatter@my-marketplace
```

**2. Write the values to a file.** The file holds one JSON object. Its keys are option keys and its values are single-line strings. For an option called `api_url`, `values.json` contains:

```json
{"api_url": "https://example.com"}
```

Include only the options you want to change. Anything you omit keeps the value already saved.

**3. Pass the file on stdin.**

```bash
claude plugin configure formatter@my-marketplace --values-stdin < values.json
```

**4. Read the result.** Claude Code checks every value against the type declared for its option. When all of them pass, it prints `Configuration saved. Restart Claude Code to apply it.` When the file contains a key that the manifest doesn't declare, or a value that fails the check, nothing at all is saved. The output is then `Failed to save configuration:` followed by the reason, and the exit code is `1`. Correct the file and run the command again.

**5. Restart Claude Code** so that the new values take effect.

If the settings you want belong to an MCP server bundled inside the plugin, take a different route: use `claude plugin install --config`, or choose the **Configure** item in `/plugin` during a session.